Managed settings in Claude Code gained two warnings in version 2.1.290. The first appears when a managed settings file is a link to a file located outside the managed settings folder. The second shows up in /status and in doctor, and it is raised when managed settings ignore sandbox allowRead paths or allowed domains that the user configured.